**Q: What kind of system is `account-only-systems.md` in Claude for Financial Advisors written for?**

It is written for systems that know accounts but not households. The file `partials/rules/account-only-systems.md`, part of Anthropic's Claude for Financial Advisors plugin, covers any system whose records are accounts and the people or entities that own them. A custodian is the example it names. What sets such a system apart is that it has no household object to look up, so a household cannot be requested from it as a single record. The rules in the file deal with that gap: how Claude finds candidate accounts, how the advisor confirms which ones belong to the household, and how account numbers are shown.